**Rate limits, Agents overview, and Compliance: one gateway element each (Claude Platform on AWS)**

**Rate limits**, **Agents overview**, and **Compliance** are Claude Console pages that mostly bypass IAM action checks on Claude Platform on AWS. Each has a single element that uses the AWS gateway, where IAM actions do apply: the **Request higher limits** button, the list of agents, and the **Compliance API** toggle, in that order. Four other pages, **Usage**, **Cost**, **Logs**, and **Spend limits**, avoid the gateway entirely, as does the **HIPAA compliance** card.